**`account_session_duration_seconds` (Compliance API settings update)**

`account_session_duration_seconds` tracks changes to the enterprise account session duration setting. It is an entry type in the `updates` array of a `ClaudeOrganizationSettingsUpdated` activity returned by `GET /v1/compliance/activities`. Its `current_value` and `previous_value` are optional numbers, measured in seconds, and either can be null. The example below shows a change from 24 hours to 8 hours.

```json
{
  "type": "account_session_duration_seconds",
  "current_value": 28800,
  "previous_value": 86400
}
```